`extraHeaders` and `extraQueryParams`, options of `RequestOptions::with()` that add extra values to a request in the Anthropic PHP SDK, each come with a rule. An `anthropic-beta` header is not the way to send betas; use the `betas` parameter of a beta method instead. A query parameter belongs in exactly one place, either as a documented parameter of the method or as an entry in `extraQueryParams`, and not in both.